Anthropic's "Building Effective AI Agents" guide illustrates architecture evolution with an unnamed e-commerce platform that went through five phases. Phase 1 was a single agent for customer inquiries, meant to prove value. Phase 2 added a routing pattern separating order status, product questions and complaints. Phase 3 brought specialized agents for each category with shared context. Phase 4 was a multi-agent system with inventory, payment and shipping coordination. Phase 5 added evaluator agents for quality assurance and continuous improvement.